Where do the model, the system prompt and the tools live in Claude Managed Agents? They live on the agent, as the fields `Model`, `System` and `Tools` of `anthropic.BetaAgentNewParams` in Go:

```go
anthropic.BetaAgentNewParams{
    Name:   "Coding Assistant",
    Model:  anthropic.BetaManagedAgentsModelConfigParams{ID: "claude-opus-5-6"},
    System: anthropic.String("You are a helpful coding assistant."),
}
```

A run that needs different values, such as another model for one job, can override them without affecting any other session. The session does so by passing `agent` in the form called `agent_with_overrides`.